A new GoHighLevel AI agent built through the AI Agents for GoHighLevel plugin always starts either switched off or in suggestion mode. This holds for all three kinds it can build: Voice AI phone agents, Agent Studio agents, and Conversation AI bots for SMS, web chat, WhatsApp, Instagram, Facebook or email. The skill in this MakeBox plugin that does the building is `create-ai-agent`.